`partials/rules/account-only-systems.md` is a rule file in Claude for Financial Advisors, Anthropic's plugin of ready-to-run workflows for Claude Cowork. Its heading is "Systems that know accounts, not households". The file covers any system whose records consist of accounts and the people or entities that own those accounts, and it names a custodian as one example. What sets such a system apart is that it has no household object to look up.